**Q: I'm on Claude Enterprise with Libraries set to Can manage. I can edit our list of approved desktop extensions, so why can't I switch the restriction on?**

Editing the list and turning it on need different permissions. The list is the desktop extension allowlist, which limits the extensions members can install in Claude Desktop. On Enterprise plans, a member whose custom role sets **Libraries** to **Can manage** can change the list but not the toggle.

An Owner turns the allowlist on, or on Enterprise plans, a member whose custom role has **Owner access**. Finish building the list, then ask one of them to turn on the **Limit the desktop extensions that your team can install on their desktop.** toggle in **Organization settings > Connectors**.